**Responses cut off after enabling adaptive thinking**

*I thought `max_tokens` only limited the visible answer. Since turning on adaptive thinking, some Claude API responses end with `stop_reason: "max_tokens"`. What's happening?*

The limit covers more than the answer. `max_tokens` caps a request's total output, thinking and response text combined. With adaptive thinking, available on Claude 4.6 and later models and Claude Mythos Preview, Claude determines how much to think, so the limit has to leave room for both parts. A `stop_reason` of `"max_tokens"` means the response reached the cap. You have two remedies: raise the limit, or lower the effort level in `output_config.effort`, the setting that controls thinking depth. The Java and PHP SDKs spell the limit `maxTokens`, while C# and Go use `MaxTokens`.